Jarred Sumner used dynamic workflows in Claude Code to port Bun from Zig to Rust, according to Anthropic's announcement of May 28, 2026. The result was roughly 750,000 lines of Rust, with 99.8% of the existing test suite passing, and the work took eleven days from first commit to merge. The port was not yet in production when the post appeared.